To stock an exam-prep site, a developer wants one response holding a full bank of practice questions, about 250,000 tokens long. The synchronous Messages API limit on Claude Fable 5.1 is 128K output tokens, so the bank will not fit.

A beta option on the Message Batches API allows up to 300k output tokens when this beta header is used:

```
output-300k-2026-03-24
```

It works with Claude Opus 5.5, Claude Opus 5, Claude Sonnet 5.5, Claude Sonnet 5, Claude Haiku 5.5, Claude Opus 4.8, Claude Opus 4.7, Claude Opus 4.6, and Claude Sonnet 4.6. Claude Fable 5.1 does not appear on that list.

The developer can submit the job as a batch on a supported model, such as Claude Sonnet 5.5, with the header. Staying on Claude Fable 5.1 means dividing the bank into parts within 128K tokens.